**Decision guide: will this request change anything in Square?**

Numbers Game – Square is a Claude marketplace plugin through which accounting firms manage a client's Square invoices and subscriptions, alongside booking the client's sales. Requests about customers, invoices and subscriptions either look something up or make a change, and changes follow stricter rules.

**If you want to know what is owed,** ask for Square invoices by days past due. Customers, invoices and subscriptions are also available on request. The tools named for aging, searching and listing are:

- `square_ar_aging`
- `square_search_customers`
- `square_search_invoices`
- `square_search_orders`
- `square_list_subscription_plans`
- `square_list_subscriptions`

**If you want to alter something inside Square,** expect a preview. The listing names these changes: creating a customer or invoice, cancelling an invoice, and starting, changing or cancelling a subscription. Each is always shown as a preview first and takes effect only after you confirm. The tools named for creating and cancelling are:

- `square_create_customer`
- `square_create_invoice`
- `square_cancel_invoice`
- `square_cancel_subscription`

**If you are a firm viewer,** you cannot change anything.

**If the company is set to read-only,** nothing can be changed for that company.

As an example, an accountant who finds an overdue invoice and asks Claude to cancel it sees a preview of the cancellation, and the invoice is cancelled only once the accountant confirms. A firm viewer making the same request could not carry it out.